**Q: New to all this. I keep seeing the word "connector" around Claude Science. Which ones actually come with the plugins?**

A connector lets Claude use an outside service. Claude Science is a set of plugins, and a plugin can bring both skills (instructions that Claude loads when a task calls for them) and connectors.

Some of the Claude Science plugins list connectors, and there are four of them:

- PubMed
- bioRxiv
- Clinical Trials, which is for ClinicalTrials.gov
- ChEMBL

These get connected through the **Claude Science: Life sciences** set. Apart from these four, Claude may offer you connectors that search papers in your field when you're looking for papers.